`addTool()` and `removeTool()` in Java change which tools a running Claude SDK tool runner (beta) offers. The equivalents are `add_tools()`/`remove_tools()` in Python, `addTools()`/`removeTools()` in TypeScript and PHP, and `AddTools()`/`RemoveTools()` in C# and Go. They need a model that supports mid-conversation system messages and tool changes, plus a runner created with the `inline-tools-2026-09-15` beta on a platform that accepts it. The same models allow new instructions mid-loop: take over the message history, then append a system message after the turn's tool results.